The reddit-ads-landing-page skill belongs to Reddit Ads Optimizer – Automations.app, a Claude marketplace plugin with nine read-only skills for Reddit Ads. Its listed purpose reads: "Review mobile ad destinations, promise match and conversion friction." The skill therefore examines where a mobile ad leads, along with promise match and the friction that affects conversion, and its role is to review these things.